**`Anthropic\Beta\Sessions\Events\ManagedAgentsTextBlock\Type::TEXT` and what replaced it**

`Anthropic\Beta\Sessions\Events\ManagedAgentsTextBlock\Type::TEXT` was the single case of an enum behind a required `type` property in the Claude PHP SDK. For API version `2026-10-21`, enums of that kind are gone. The property is a string that defaults to its one possible value, which is how `Anthropic\Messages\TextBlockParam` already stored its `type`. Nearly all the changed properties sit on Managed Agents classes under `Anthropic\Beta`. `withType()` now accepts the string only. Optional properties are an exception: the `type` of `Anthropic\Beta\Environments\BetaPackages` still has an enum.